Imagine a company launching a product that brings in a type of support ticket its Claude-based router has not handled before. The team can rehearse such a change by adding new ticket types and timing how long the router needs to classify them with satisfactory accuracy, for example above 90 percent. Reaching that level within 50 to 100 sample tickets meets the goal. This test, which also applies to shifting ticket patterns, measures adaptation speed.